Comparing used-car listings means long lookups, so a price-research tool's developer has a task on the backlog: write code that notices when Claude pauses partway and sends the conversation again.

On the Claude API, that pause is the stop reason `pause_turn`, returned when a server-side tool hits its iteration limit. Whether the task is needed depends on the installed Python SDK version. The tool uses `client.beta.messages.tool_runner(...)`, the beta-namespace helper that drives the tool loop, and from `anthropic` 1.1.0 this runner resumes `pause_turn` by itself. The automatic resume cannot be assumed on earlier releases, so the version check comes first.

If the app streams with `stream=True` and mirrors its own history, it still treats `pause_turn` as a continuing turn. It appends the assistant message and adds no tool result, since `runner.generate_tool_call_response()` returns `None` for a paused turn.